Exposing the SDK Secret in client code, using long-lived tokens and generating signatures for unauthenticated users are three mistakes to avoid in a Zoom Meeting SDK integration. Each has a matching practice: produce the JSON Web Token signature on the server, give it a short expiry time, and validate the user first. These do-and-don't pairs form the security guidelines of the Meeting SDK authorization reference, a file in the Zoom plugin of Anthropic's knowledge-work-plugins repository.